Opening with no consent prompt, working for whoever the page is later shared with, and keeping every number traceable to the figures block all depend on one choice: the published page never queries the database when it is viewed. Instead, the numbers are computed in code by the skill from the stored records and written into the HTML at publish time. That is the "Keep the page static" rule for live dashboards in the Claude for Manufacturing plugin.